A beekeeper has a working early version of a hive-tracking app on her phone and is unsure what to do with it. She is tempted to show it to investors as proof that other beekeepers need it.

Anthropic's Founder's Playbook says a working prototype is easy to mistake for concrete evidence that a startup is solving a real problem, but it is not that evidence. The Playbook gives the prototype a different job: it is "a useful pressure-testing prop for conversations with potential users". The conversations themselves are the real evidence.

The app therefore still has a use. She can bring it to other beekeepers and talk with them about the problem it is meant to solve. What those potential users say is what counts toward problem-solution fit, the Playbook's term for qualitative evidence that a founder is solving a real problem for real people.